Rosa has just received freshly generated code for a hardware store's assistant and has no API credentials yet. She wants evidence that it runs and that conversations are really being saved.

The verify step of `/scaffold-commerce-agent`, in the commerce-builder plugin, provides that. It first runs the project's linter on the generated code, plus the type checker when the project has one. It then constructs the agent with the stub backend and a fake client from `commerce_common.testing`:

```python
FakeClient([text_message("hello")])
```

One message is sent, and the check asserts that a `text_delta` event comes back. When the agent runs as a service, the message goes through the chat route and the session is loaded again. Finding the turn in the transcript proves the session store. Once Rosa has credentials for her chosen platform, one turn is also run on the real client and the reply is shown.